Two friends set up the same tool on the same evening. One is employment counsel at a hospital system, and the other works at a legal aid office. They compare notes and find they were asked different questions.

Both were running the cold-start-interview skill of the employment-legal plugin in Anthropic's claude-for-legal repository, which branches on the practice setting. For midsize firm, large firm and in-house users, such as the hospital lawyer, it asks about the reporting line, who approves terminations above the severance threshold, and who signs off on RIFs (reductions in force).

For government, legal aid and clinic users, the skill follows the supervision model. The legal aid lawyer is asked who reviews work product, what the sign-off chain looks like for client communications, and whether a supervising attorney of record is assigned per matter.